# Worked example: setting inference geos on a Claude API Workspace

A Workspace in the Claude API has a data residency configuration that controls which inference geos are permitted and which one is used by default. The two geo values are `"global"` and `"us"`. The configuration is changed with Update Workspace, part of the beta organization API, by posting to the Workspace's path with its string ID. The `anthropic-version` and `anthropic-beta` headers are optional on this endpoint.

**Goal:** permit both geos, and use `"us"` whenever a request doesn't pick one.

```http
POST /v1/organizations/workspaces/{workspace_id}

{
  "data_residency": {
    "allowed_inference_geos": ["global", "us"],
    "default_inference_geo": "us"
  }
}
```

The array in `allowed_inference_geos` names the specific geos that the Workspace permits. The second field, `default_inference_geo`, is the geo applied when an inference request omits the parameter. The pair is valid because `"us"` appears in the array.

**Variation: allow every geo.** The same field takes a plain string in place of the array:

```json
{
  "data_residency": {
    "allowed_inference_geos": "unrestricted",
    "default_inference_geo": "global"
  }
}
```

With `"unrestricted"`, all geos are allowed and the membership rule no longer applies, so the default may be either `"global"` or `"us"`. Note that `"unrestricted"` is the whole value of the field; the array form holds only `"global"` and `"us"`.

**Variation: permit a single geo.** A list of `["us"]` leaves one valid choice for `default_inference_geo`, namely `"us"`, since the default must be a member of any explicit list.